**In code, how do I decide whether a Claude API 429 deserves a page to a human or just a pause?**

Check the error code. Hitting a rate limit and reaching your usage tier's monthly spend cap both return status 429 with type `rate_limit_error`, so neither the status nor the type separates them. The error code does.

The distinction matters because the spend-cap version behaves differently. It comes without a `retry-after` header, the header that normally says how long to wait, and requests keep failing until access resumes. That makes it the one to escalate, since a short pause won't clear it. If you call the API without the SDK, follow `x-should-retry` and `retry-after` when they're present, and use backoff with a retry limit.